# Interview question: how would you handle a tool that takes a long time on the Claude API?

**Prompt.** Your application gives Claude a custom tool, `render_report`, that is slow to finish. You wrote the tool loop yourself. How do you reply to the call?

**A strong answer starts with the ordering rule.** When Claude emits a `tool_use` block, the `user` message carrying its `tool_result` must be the very next message. Inserting a "still working" message between the two breaks that rule. The error "tool_use ids were found without tool_result blocks immediately after" signals that result formatting needs checking.

**It then names the async option.** A `tool_result` block has an optional `status` field. With it, code can answer the call before the tool completes and deliver the real output in another `tool_result` block afterward. For such async tools, only the call's first result has to follow immediately; later blocks for the same call are sent in later messages. A candidate should add that `status` is one part of making calls async, since the request and the loop have further requirements.

**It gets the fields right.** A result block has `type` set to `tool_result` and a `tool_use_id` equal to the `id` of the call. Both `content` and `is_error` can be left out, so this is a valid empty result:

```json
{ "type": "tool_result", "tool_use_id": "toolu_01A09q90qw90lq917835lq9" }
```

If rendering fails or the call was invalid, the block sets `is_error` to `true`.

**It does not assume one round.** Claude continues its response from the results and may ask for more tools. The loop reads `stop_reason` after each request and repeats the cycle of running tools and returning results for as long as the value is `tool_use`. Because Claude might retry after an error result, the loop also caps retries.